**Q: Background requests behind a Claude apps gateway run on Haiku 4.5 now, right? Even if my session is on something else?**

Right, with one exception. Claude Code 2.1.295 moved background requests made behind a Claude apps gateway onto Haiku 4.5, where they had been using the session's model. The exception is a gateway that doesn't serve Haiku 4.5. In that case the background requests fall back to the session's model. Whether your background traffic actually lands on Haiku 4.5 therefore depends on what your gateway serves, and the changelog entry covers only sessions behind a gateway.